**Calling an MCP tool too early in Claude Code**

If an MCP tool is called while it has not yet been loaded, the response now includes the schema of the input that tool accepts. Anthropic's changelog lists this under improvements to MCP tool errors. The release that introduced the returned input schema for these early calls is Claude Code 2.1.318.